**Custom tools for richer answer types**

A custom tool in the Claude Agent SDK is the way to collect answers that `AskUserQuestion` cannot express, since that tool offers at most 4 options per question with short string labels. For sliders, color pickers or multi-field forms, define a custom tool whose input schema matches what the UI collects. The round trip is identical to the one in the TypeScript AskUserQuestion HTML previews demo: the server waits on a promise, and the browser resolves it.